Permission to edit is not permission to commit or to spend. A developer who asks for speedups in a Claude API project, with words like "find what you can" or a specific idea, has already agreed to uncommitted working-tree edits, though unattended work is done in a temporary copy instead. Someone who asks a question, wants links, says "change nothing", or types only the subcommand receives a described diff as an offer. Commits, branch switches and billed runs wait for a separate yes. These consent rules govern the claude-api skill's `/claude-api latency-optimize` workflow.